**The Claude Code apk repository for Alpine Linux**

The Claude Code apk repository installs Claude Code on Alpine Linux. Setting up its `stable` channel means downloading the signing key, appending the repository URL, and adding the `bash` and `claude-code` packages:

```sh
wget -O /etc/apk/keys/claude-code.rsa.pub \
  https://downloads.claude.ai/keys/claude-code.rsa.pub
echo "https://downloads.claude.ai/claude-code/apk/stable" >> /etc/apk/repositories
apk add bash claude-code
```

Check the key before trusting it by running `sha256sum /etc/apk/keys/claude-code.rsa.pub`. The reported hash should be `395759c1f7449ef4cdef305a42e820f3c766d6090d142634ebdb049f113168b6`.